`fallbacks`, a server-side request parameter in beta on the Claude API, is the switch that gives a refused request a second attempt on another model. The server applies it only when the caller includes it. A Python call to `claude-fable-5-2` (Claude Fable 5.2) that omits the parameter has no automatic backup, so a decline on policy grounds simply stops the request. The Batches API rejects the parameter. It is unavailable on Amazon Bedrock, Vertex AI and Microsoft Foundry, and it is not listed for Claude Platform on AWS; on those platforms, register the client-side `BetaRefusalFallbackMiddleware` on the client instead.